**The values `"aborted_streaming"` and `"aborted_tools"` (Python Agent SDK)**

`"aborted_streaming"` and `"aborted_tools"` are the two values that a turn reports in the Python Agent SDK after being stopped by `ClaudeSDKClient.interrupt()`. Code that handles interrupted turns should expect either one. The value is found in the `terminal_reason` attribute of the turn's `ResultMessage`, which arrives in the `receive_response()` loop that drains the stopped task.

```python
# Inside an async with ClaudeSDKClient() as client: block, after interrupt();
# ResultMessage is imported from claude_agent_sdk
async for message in client.receive_response():
    if isinstance(message, ResultMessage):
        if message.terminal_reason in ("aborted_streaming", "aborted_tools"):
            print(message.terminal_reason)
```